**Q: On an older Claude Desktop build, the connection test to our gateway reported the model as rejected. The model name was fine. What else could cause that?**

A missing TLS client certificate could. Before Claude Desktop v1.52386.0 (2026-09-10), the connection test for third-party (3P) deployments reported the model as rejected when the gateway required a TLS client certificate that the device did not have. That release improved the result for this case. The test now says that the device did not present a certificate the gateway accepts, so the connection could not be tested. If you see that message on v1.52386.0 or later, the thing to examine is the device's client certificate.